**Legacy ZDR and self-hosted Managed Agents: the one ZDR exception**

Legacy ZDR is the arrangement named in the single exception to the zero data retention (ZDR) status of GitHub access in Claude Managed Agents (beta). GitHub access, which mounts repositories in a session sandbox, is not eligible for ZDR unless it is used with self-hosted Managed Agents under Legacy ZDR. Sessions are stateful resources, and a session's transcript persists until the developer deletes it.